**No appeal, and no halt either**

An operator watching a Claude Managed Agents session may notice that a tool call was blocked, send an approval, and get a 400 back while the session goes on working. Nothing is broken in that sequence. The server had evaluated the call as high-risk, so the tool never ran, and a `user.tool_confirmation` event cannot reverse such a ruling. Because the session keeps running instead of waiting or ending, no approval step is open for that call. This is how a server denial behaves under the `auto` permission policy.